The `call-list` skill in Anthropic's Small Business plugin drafts a brief follow-up for any lead who has an unanswered email older than 3 days. The draft is a reply on the existing thread and follows this template:

```
Subject: Re: {thread subject}

Hi {first name},

{One sentence referencing prior conversation}. {One sentence with a clear next step or question}.

{Sign-off}
```

Drafts go to the owner for approval and are never sent automatically.